A teaching assistant is updating a lab handout on running agents on students' own compute. The old handout told students to create everything by hand on Anthropic's web dashboard, and he needs to know which of those steps still apply.

The handout follows the self-hosted sandboxes examples for Claude Managed Agents, Anthropic's hosted runtime for stateful, tool-using agents. Those examples now live in the anthropics/claude-quickstarts repository, and one Console step is gone while another remains. The environment, which in the self-hosted setup is a work queue that the user's own compute claims sessions from, is no longer created by hand in the Console. It is now a file, created with `ant apply`, as is the agent.

The environment key, however, is still minted in the Console. His revised handout should drop the manual creation step and keep the step where students mint the key there.